**We upgraded a claude.ai project, but usage keeps appearing under the archived classic one. Shouldn't everything have moved to the new project?**

Not everything moves. Chats and sessions that started before the upgrade stay with the classic project, and their usage is still counted under that project and under its tags.

The upgrade archives the classic project and creates an upgraded project in the new projects experience, with a different ID. New work runs there. What decides where older usage lands is when the chat or session began. If you report by project tags, which have beta endpoints, remember that the classic project's tags still apply to that earlier work.